**Q: I want my Zoom bot to get raw meeting audio, but it will live in a container on a headless server. Is there any sound setup I have to do for the Linux Meeting SDK?**

There is. According to the Meeting SDK Linux guide in the partner-built Zoom plugin (anthropics/knowledge-work-plugins), raw audio requires PulseAudio setup in Docker or headless environments. You install the `pulseaudio` package and write `~/.config/zoomus.conf` with a `[General]` section that contains `system.audio.type=default`. The guide does both in the runtime stage of its Dockerfile:

```dockerfile
# PulseAudio setup (required for raw audio)
RUN apt-get update && apt-get install -y pulseaudio && \
    mkdir -p ~/.config && \
    echo "[General]\nsystem.audio.type=default" > ~/.config/zoomus.conf
```